**Q: Our coding assistant dates from Claude Sonnet 4 and has a handler for `undo_edit`. What happens to the file editing tool on Claude Sonnet 5.6?**

It needs a version update. `text_editor_20250728` is the one version of the text editor tool that Claude Sonnet 5.6 accepts on the Claude API. Coming from Claude Sonnet 4, make these changes:

1. Use the `text_editor_20250728` version.
2. Give the tool the name `str_replace_based_edit_tool`.
3. Delete the code that handles the `undo_edit` command.

One more tool may need attention in the same migration. If your assistant uses code execution, upgrade that tool to `code_execution_20260521`. These steps also apply if you start from an earlier Sonnet model, such as Claude Sonnet 3.7.